**Saved reasoning disappears under another organization**

If a stored Claude Opus 5.6 conversation is resent from a different, unlinked Claude API organization, its thinking blocks are dropped by the API. The fix is routing: record which account (organization, on the Claude API) produced each conversation and send it back through that one. Where conversations truly have to move between your own organizations, your account team is the contact for linking them. The behavior comes from an account restriction on Claude Opus 5.6 thinking blocks, relevant to code arriving from Claude Sonnet 5 or Opus models 4.1 through 5.5.